**Best use cases for Claude's enterprise search?**

Anthropic singled out three when it announced the feature on October 16, 2025. Enterprise search, which lets Claude search across a company's connected data sources in one place, is in Anthropic's words "particularly valuable" for onboarding new team members. The company says the same about answering strategic questions, and its example is analyzing patterns in customer feedback. The third use is quickly identifying the right internal experts to consult on any topic.